If an MCP connector is missing from an OAuth app's settings in the Claude Console, the account in use may hold only one of the two roles it needs. The connector shows there only when the person both manages its listing on claude.ai and is an Admin of the Console organization. Team and Enterprise plan developers should work from an Owner or Primary Owner account. The signing in with Claude beta therefore requires a single Claude account to manage the app and the listing.